HTTP `400` from an Access Transparency transparency log endpoint (beta, Compliance API) has these possible causes:

- `anthropic-version` is empty or names a version that is not available.
- `organization_id` is malformed, or a parent-organization key left it out.
- A query parameter is unknown, or one of the endpoint's own parameters is invalid.
- The Compliance API is not enabled.
- The key covers the whole parent organization, and the Compliance API is enabled for your organization but not for that parent.